**Q: We do business in several US states and we're in a regulated industry. How does the ai-governance-legal onboarding deal with those two things?**

It handles each by asking you first and researching second. For state law, the cold-start-interview skill (the onboarding interview of the ai-governance-legal plugin in Anthropic's claude-for-legal repository) tells Claude to ask which US states the company operates in. Claude is then to research, for each state, the AI, biometrics and automated-decision laws currently in effect or pending.

For sector regulation, the skill names financial services, healthcare, employment, education and critical infrastructure. Claude is instructed to ask about the company's sector and to research the sector-specific AI guidance issued by the relevant regulator or regulators.